**A shortened tool argument with no error raised**

Suppose a `write_file` tool with `eager_input_streaming: true` (unbuffered, unvalidated input streaming on the Claude API) receives a `contents` value that stops at a quotation mark, and nothing was thrown. An exception handler alone would miss this, so the input has to pass a check against the tool's schema before execution. The cause lies in how the Python and TypeScript Claude SDKs assemble fragments. Their tolerant partial-JSON parser closes a string at an unescaped inner quote and discards trailing garbage, frequently yielding a truncated object.